Shrinking and enlarging screenshots is all a brewery's developer has tried so far. His agent logs tank readings in a desktop production program using computer use on Claude Sonnet 5, and he has tested 720p and 1080p without getting quite the behavior he wants.

Image resolution is one dial, and effort is another. The effort parameter trades Claude's intelligence against token spend, giving up capability for faster speed and lower cost. On Claude Sonnet 5 it defaults to `high`, and the other levels are `max`, `xhigh`, `medium` and `low`. Experimenting with these levels can help tune how the model behaves when it operates an interface.

The ideal combination for this use case comes from his own testing. He can replay a fixed set of logging tasks at several effort levels and resolutions and compare the outcomes.